**Decision guide: Claude chat or Claude Cowork?**

This guide follows the rule of thumb in "Best practices for getting started with Claude Cowork", an article dated June 3, 2026 by Austin Lau, Anthropic's growth marketing lead. The article explains when to use Claude Cowork, how to decide which workflows to delegate, and concrete steps for getting started. Claude Cowork is the workspace in the Claude desktop app for handing work to Claude.

**Will a few exchanges cover it?** Lau sends a question, an explanation, a brainstorm or a gut check to chat.

**Is a deliverable needed?** A file someone will open, a deck someone will present or a spreadsheet to be sorted goes to Claude Cowork.

**Does the work spread out?** He also picks Claude Cowork for anything multi-step, anything touching more than one file, file type or app, and anything you would call a task rather than a question.

Two of Lau's paired examples show where the line falls. VLOOKUP and INDEX MATCH are spreadsheet lookup formulas, and a QBR is a quarterly business review.

| Request | Workspace |
|---|---|
| How do I VLOOKUP something? | Chat |
| Go through my spreadsheets and change all the VLOOKUP to INDEX MATCH. | Claude Cowork |
| What should I cover in our business review meeting? | Chat |
| Read the last three months of meeting notes in this Google Drive folder and build me a QBR deck using our template. | Claude Cowork |

Lau names two ways to get the choice wrong. The most common is reaching for chat for everything and never feeling the difference Claude Cowork can make. The opposite error is giving Claude Cowork one-off questions and then waiting for something chat would have answered in five seconds.